# Saving files from an MCP App in Claude

An MCP App adds an interactive UI to an MCP server, and Claude renders that UI. Each rendered instance of the UI is called a view. A view sometimes needs to hand the user something to keep, such as a CSV file or an image. In a shopping list app, for example, an export button can save the list to the user's device as a CSV file.

Web developers usually reach for an `<a download>` link, a `blob:` URL or a `data:` URL for this job. None of the three starts a download in Claude, because the app's UI runs in a sandboxed frame. Every export has to go through `app.downloadFile`, which the view's script calls with the contents of the file. The method requires `@modelcontextprotocol/ext-apps` 1.1.2 or later.

Calling the method doesn't save anything on its own. Claude first asks the user to confirm. It opens a dialog titled **Download file**, or **Download files** when the request holds several files, and the dialog lists the files in the request. The download starts when the user clicks **Download**.

Because a dialog appears, the timing of the call matters. The app should send the request when the user clicks a control in the view, while the view is on screen, so that the user expects the dialog. In the shopping list app, the click on the export button is the moment to call `app.downloadFile`.